**Q: What is Unpaid Intern? I saw the name come up in connection with Claude.**

Unpaid Intern is a plugin listed on the Claude marketplace, at claude.com/marketplace/plugins/unpaid-intern. Its listing describes it as "a free second brain for work." The idea, as the listing presents it, is that the plugin takes work material such as meeting transcripts, docs, tickets and email and turns it into things like a morning briefing and follow-ups, stored in plain files that the user owns. The listing shows one component, named unpaid-intern, along with slash commands such as /briefing, /capture and /debrief.